Hooks from plugins delivered through Claude Desktop can stop running in Code sessions (Claude Desktop 19.56994.0 or later) because of the JSON on the Enterprise Admin Console's **Claude Code** page. If the plugins themselves are missing at session start, the cause is `disableSideloadFlags` set to `true`. If the hooks are switched off, the setting responsible is `disableAllHooks` or `allowManagedHooksOnly`. With the latter, a plugin's hook survives only when the admin copies it into the JSON.